**Admin API keys missing from a key listing**

An unfiltered listing of an organization's Claude API keys leaves out Admin API keys; they are included only when the request asks for them by type. The type filter recognizes four values, `"user"`, `"service_account"`, `"legacy_workspace"` and `"legacy_admin"`, which together make up `BetaAPIKeyType`. On the beta List API Keys endpoint (`GET /v1/organizations/api_keys`), that filter is the array query parameter `key_types[]`.

```bash
curl -G https://api.anthropic.com/v1/organizations/api_keys \
    -d 'key_types[]=legacy_admin' \
    -H 'anthropic-version: 2026-10-21' \
    -H "Authorization: Bearer $ANTHROPIC_API_KEY"
```